When Claude works in Slack, the access available to it can be grouped under one name. That group covers connectors, Plugins, repositories, credentials, and domains, and Claude can use it in a single Slack channel or in a Slack workspace. Claude Tag calls such a named group a Bundle, and the beta organization endpoints of the Claude API return one as a `BetaClaudeTagBundle` object.